**Tracing turns and tool calls of a deployed Claude Agent SDK agent**

To see each turn and each tool call of a deployed agent in an observability backend, you change configuration and leave the code alone. The Claude Agent SDK already produces OpenTelemetry spans for that activity, so the remaining step is pointing it at a collector. In the Claude Cookbook's Python hosting example, this takes no edits to `server.py`, the HTTP server inside the container. Wherever the container's environment is defined (`docker-compose.yml` on Docker, `modal_app.py` on Modal, the Deployment on Kubernetes), add `OTEL_EXPORTER_OTLP_ENDPOINT=http://your-collector:4317` for the collector address and `OTEL_SERVICE_NAME=research-agent` for the service name.